**Q: New admin here. I figured plain chat is covered by the BAA on Claude Enterprise, but talking to Claude or having it search the web surely isn't?**

Those features are covered too. In Claude Enterprise, Chat, Voice, Web Search, and Research are all covered as Eligible Services under Anthropic's Business Associate Agreement (BAA).

The date of acceptance matters: this coverage applies under versions of the BAA accepted after December 2, 2025 (12/2/25), so check when your organization accepted it. Coverage also depends on your Primary Owner having activated HIPAA compliance in organization settings under "Data and privacy" and accepted the BAA. A standard Claude Enterprise plan has no BAA coverage without that action.